Two teams have merged, and their engineering manager is reorganizing how Grafana dashboards are grouped. She needs to list nested groups, create and rename some, and remove one that still contains alert rules.

Grafana's folder endpoints do this, per the grafana-api skill reference in Anthropic's claude-tag-plugins repository. `GET /api/folders` lists folders with `limit` (default 1000, acting as page size), `page`, and `parentUid` for nested folders. Creating, updating and deleting look like this:

```
POST /api/folders
{"uid":null,"title":"...","parentUid":"..."}

PUT /api/folders/{uid}
{"title":"...","version":N,"overwrite":bool}

DELETE /api/folders/{uid}?forceDeleteRules=true
```

The update body carries `title`, `version` and `overwrite`. On delete, `forceDeleteRules=true` also deletes the alert rules inside the folder, so she adds it only when she wants those rules removed as well.